A written scope definition is the antidote to scope creep that Anthropic's Founder's Playbook prescribes for an AI-native startup's MVP (minimum viable product). It is created before building begins and describes three things: what the product does, what it deliberately does not do, and the specific evidence from real users that would justify adding something new. The guide says this moves the decision point away from "should we build this?" and toward whether a critical mass of users have said that they can't get value from the product without it.